**`UserPromptSubmit` blocking a message that starts its own turn**

When a `UserPromptSubmit` hook blocks a message that starts its own turn, or stops it with `continue: false`, a TypeScript Agent SDK application still receives a result from Claude Code. It is a success result with `is_error: false` and `num_turns: 0`, and it echoes the message's `uuid` in `user_message_uuid` as other results do. The result has no `terminal_reason` field, so read `result` to get the block message or stop message. Messages blocked while another turn is running are handled differently.